The "[Retiring] Intuit QuickBooks" connector for Claude handles invoices and estimates in five ways: it can create, update, send, duplicate and schedule them. It can also add customers and products, and it can generate and send payment links and reminders. Its listing states that these actions come "always with a clear preview and your confirmation before anything is sent." The connector will stop working in January 2027.